**Q: My stream parser watches for `tool_use` blocks, but it never fires when Claude searches the web. I assumed a search was reported like any other tool call. What am I missing?**

The block type is different. In a streamed Claude Messages API response, a call to the web search tool begins with a `content_block_start` event whose block type is `server_tool_use`, not `tool_use`. Here is that event from a `claude-opus-5-6` stream:

```sse
event: content_block_start
data: {"type":"content_block_start","index":1,"content_block":{"type":"server_tool_use","id":"srvtoolu_014hJH82Qum7Td6UV8gDXThB","name":"web_search","input":{}}}
```

Match on `server_tool_use`, then read the `name` field, which is `web_search`, and the `id`, which here is `srvtoolu_014hJH82Qum7Td6UV8gDXThB`. The `input` object is empty (`{}`) in this opening event, so the search query isn't available yet. It streams in through the delta events that follow.